**One shell tool plus five file tools**

Count the standard tools that a self-hosted Claude Managed Agents (beta) worker can offer and you get six. One is `bash`, and the other five are the file tools: `read`, `write`, `edit`, `glob` and `grep`. A single SDK function produces all the implementations once you hand it an `AgentToolContext`, the object defining the working directory and path policy. The function is spelled differently per language:

| SDK | Call |
| --- | --- |
| Python | `beta_agent_toolset_20260401(env)` |
| TypeScript | `betaAgentToolset20260401(ctx)` |
| Go | `agenttoolset.BetaAgentToolset20260401(env)` |